**SubagentStop hook in Claude Code**

SubagentStop is the Claude Code hook event that fires whenever a subagent created via the Task tool finishes. It works the same way as the Stop hook and mirrors its configuration structure, but it triggers for the subagent rather than the main agent. It serves to validate that subagent output meets quality criteria, trigger follow-up actions based on results, and log subagent activity for debugging or auditing.

```json
{
  "hooks": {
    "SubagentStop": [
      {
        "hooks": [
          {
            "type": "prompt",
            "prompt": "Evaluate the subagent's output. Verify the task was completed correctly and the results meet quality standards. If the output is satisfactory, respond with 'accept'. If issues exist, respond with 'reject' and explain what needs to be fixed."
          }
        ]
      }
    ]
  }
}
```